**Q: Memory tool `rename` failed. What do I send back?**

That depends on which side of the move caused the failure. In the Claude API memory tool, `rename` takes `old_path` and `new_path`, and your handler (the code in your application that runs the operation) has two recommended error strings:

* Nothing at the source: `"Error: The path {old_path} does not exist"`
* Something already at the target: `"Error: The destination {new_path} already exists"`

In the second case, leave whatever is at the destination untouched. Put the message in `content` of the tool result and set `is_error` to `true`:

```json
{
  "type": "tool_result",
  "tool_use_id": "toolu_01C4D5E6F7G8H9I0J1K2L3M4",
  "content": "Error: The destination /memories/final.txt already exists",
  "is_error": true
}
```